A developer at a property management company keeps many Claude Managed Agents for tenant questions, maintenance and billing. She wants a compact inventory with one line per agent, and her current script loops over a full JSON dump to discard most of it.

The `ant` CLI, Anthropic's command-line tool for the Claude API, can trim the response itself. Its `--transform` flag takes a GJSON path, an expression that selects fields from JSON, so `jq` is unnecessary:

```sh
ant beta:agents list --transform '{id,name,model}' --format jsonl
```

On list endpoints the path runs once per item, so `{id,name,model}` describes a single agent. It does not run on the envelope, the outer response object that wraps the items. The exception is `--format raw`, where the path applies to the whole page. Agents are a beta resource, and the `beta:` prefix makes `ant` send the right `anthropic-beta` header.